**How to Label Unknown Counterparties with the TRES Finance Plugin**

The TRES Finance plugin for Claude Code includes a pair of skills that together turn unidentified external addresses into named contacts in TRES Finance. One exports the addresses, the user labels them, and the other brings the labels back in.

**Step 1: Export the unidentified addresses.** Run `tres-export-3rd-party-contacts`. It pulls unidentified external addresses from `accountTxsSummary`, removes duplicates and sorts what remains by activity. The result is an XLSX workbook with two tabs: an import-ready Contacts tab and an Address details tab.

**Step 2: Label the rows.** Fill in the workbook with names and tags for the addresses you recognize. The import step expects these headers:

```
Contact Name, Contact Address, Contact Tag
```

**Step 3: Import the labels.** Run `tres-import-contacts` on the labeled file, which may be CSV or XLSX. The skill parses the file, validates its rows and previews the import. It then applies `setCustomAccountName` / `setCustomAccountNameLabelTags` in batches, reporting progress as it goes and reporting failures.

**Related skills.** Contact files should not be confused with bulk transaction files. For a CSV of transactions, the plugin has a separate skill, `tres-upload-tx-header-validation`, which validates that file's headers. Changes to organization or platform settings go through `tres-settings-management`, and feedback about the plugin can be submitted with `tres-request-skill-update`; both of these work over MCP (the Model Context Protocol), the connection the plugin uses to reach TRES.